User actions, a session state store, token/role policy and meeting callbacks each sit under a different component of a Zoom Meeting SDK Android app, as drawn by the partner-built Zoom plugin for Claude. In that order, the components are the Android UI, the App Meeting Service, the Backend Signature API and the Zoom Meeting SDK. The chain runs in the same direction, starting at the Android UI and ending at the SDK. The plugin's Android architecture guide titles this diagram the Reference Flow.